Using the reasoning capabilities of models and delivering real business impact are the two qualities that together make a good agent-shaped use case, according to Anthropic's forward deployed engineers. To test for them, the engineers first rule out simpler solutions and then ask whether an agent can do the work well (technical shape) and whether it should be built (commercial shape). Answers of yes or mostly yes lead them to advise building an agent. These two halves form what their playbook calls the "should this be an agent?" checklist.